When people show up in the SCIM directory with correct Identity Provider assignments yet never become members of a Claude Enterprise organization, seat supply is the thing to verify. Adding members requires seats that are both purchased and still available, so a shortfall is fixed by buying more. The count of available seats is displayed in Organization settings > Organization and access.